A language-tutoring app is migrating to newer Claude models, and its developer needs to decide which model tiers are worth testing for savings without running every one first.

The cost-plausibility screen does this on paper. For each candidate tier, it projects the cost of the low-effort cell at matched effort: that tier's token prices multiplied by a low-effort billing texture, the token profile of the workload. The round-0 diagnostic, run on the old model before the model × effort search, has normally bought that texture already through its effort-sensitivity runs. Sometimes only the texture at the baseline's own effort exists. In that case the developer discounts it by the effort ratio measured in round 0, and only then applies the screen's bar for moving a tier out of the grid.